**Reporting where the pointer is from a Python desktop driver**

The pointer's location goes back to Claude as an `x` value and a `y` value, and the screen goes back as base64 PNG data. Pixel positions in that PNG are what Claude's coordinates mean. In the Claude Python SDK's beta computer toolset, the picture is wrapped as `BetaScreenshotResult(data=data, media_type="image/png")` by the `screenshot` method. The location is returned by `cursor_position` as a `BetaComputerCursorPositionResult`:

```python
def cursor_position(
    self, context: BetaToolsetCallContext, input: BetaComputerCursorPositionInput
) -> BetaComputerCursorPositionResult:
    x, y = self.display.cursor()  # your own desktop wrapper
    return BetaComputerCursorPositionResult(x=x, y=y)
```